Reading a child organization's block on a directory connector is possible with a key that has the `read:org_audit` or `read:compliance_org_data` scope and was created for all of the parent organization's linked organizations. The caller names the child, by UUID or by `org_`-prefixed ID, and Get Connector Request Block reads it in place of the organization where the key was created. The query parameter for this is `organization_id`. It applies within the Claude API's Connectors API, a Claude Enterprise beta unavailable to Claude Platform (Claude Console) or HIPAA-readiness organizations.